**`programs.cyber`**

`programs.cyber` on a Claude API user profile (beta `BetaUserProfile`, a record of an entity that a platform serves) gives the profile's standing in Anthropic's Cyber Verification Program. It is `null` when the profile has no status in the program. Only retrieving the profile gives the full answer, because a list or update response can show `null`, or a status other than `active`, for a profile that reads `active` when retrieved. The parent `programs` object is present when the request sends no user-profiles beta header.